**Q: "Couldn’t validate that repository." No findings, no details. What now? (Claude plugin directory developer portal.)**

Three different checks produce that error, and it doesn't say which one failed, so go through all three:

1. **File names.** Names must be valid on Windows and macOS: no colon, no trailing dot or space, no device name such as `con.md` or `prn`, and no two names differing only by capitalization.
2. **Plugin path.** Folders on the path use only letters, digits, dots, hyphens, and underscores, and the path you enter matches the repository's capitalization.
3. **`.gitattributes`.** No file may contain `export-ignore` or `export-subst`. Files at the root, above the plugin folder, or inside it may not contain `filter` (Git LFS included) or other attributes that rewrite file contents.

These problems stop validation before a report exists, which is why no findings appear.